**Which headers does the Managed Agents event stream accept? And is it still in beta?**

The Stream Events endpoint for Claude Managed Agents sessions, `GET /v1/sessions/{session_id}/events/stream`, is listed under the beta Claude API. It defines three header parameters, and all three are optional:

- `anthropic-version` takes a string.
- `anthropic-beta` takes an array of `AnthropicBeta` values.
- `anthropic-workspace-id` takes a string.

`anthropic-beta` is the only one typed as an array, so it can hold several values, while the other two are single strings. The session whose events you want is chosen through the `session_id` path parameter, which is also a string.